**Resending one summarized message "for context" backfires**

After compacting a `claude-opus-5-5` conversation, a developer adds the user's original request back in below the block so that Claude sees the full wording. That message was already summarized, and sending it again invalidates the thinking in the retained turns. Omitting a message at the boundary, slipping a new one in, or editing a retained message does the same damage. Claude API compaction with preserved thinking (beta, `compact-2026-09-04`) expects the history to resume unaltered, right where the summary stopped. This is the condition that kept turns directly follow the summarized messages and are sent unchanged.